**Q: Claude for Excel and Word are working over our third-party provider. Is adding Outlook just another install?**

Not quite. Claude for Outlook has two extra requirements on every third-party connection path (LLM gateway, Bedrock direct, Vertex AI direct, and Foundry direct).

First, an admin must grant Microsoft Graph consent for four permissions:

- `Mail.ReadWrite`
- `Calendars.Read`
- `User.Read`
- `offline_access`

The consent can be granted via Anthropic's app or via your organization's own Entra app registration.

Second, the model matters. Claude for Outlook needs Claude Opus 4.7 or later, or Claude Sonnet 5 or later, available on your connection path. Confirm that one of those models is reachable through your provider or gateway before you roll Outlook out.